Resumption tokens are what the Resumable Messages beta uses to let a Claude Messages API stream be resumed. The request must enable the feature. When a token is issued, it arrives in the stream's `message_delta` event, and the client sends it in a later request to resume. Should the stream of that later request fail, the remedy is a retry: the same request, carrying the same token, is sent again.